The sample creative brief in the ad-manager skill of Anthropic's Small Business plugin is written for a made-up company, Okonkwo Mechanical. Its fields are Message, Format, Visual, Text on art, Secondary, Brand, Avoid and Deliverables. For the brand details, Claude is told to confirm colors, logo and fonts against what the owner has actually used before. If none is on file, Claude should ask once and note it rather than picking.